Running a whole week of agent traffic twice, once with reuse of repeated prompt text and once without, would double the bill for a hotel-booking company's code-repair bot. Its developer wants the saving as a number without that experiment.

The feature is prompt caching, and Anthropic's SWE-bench Pro caching factors come from arithmetic on recorded token counts from Claude Opus 5.5 and Claude Sonnet 5.5 runs. The numerator is the cost with every input token at the input price and output tokens unchanged. The denominator is the cost as a customer's organization is metered: each request's prior prompt is a cache read, and its new tokens are a 5-minute cache write. A task's first request is priced as a cache write.

The developer can apply the same division to the bot's usage records, using its own model's prices, because the cache-read price differs by model.